The Max-to-Ultra upgrade changes the Claude API credits included with the plan in two steps. Prorated API credits are delivered right away, and after that $200 USD arrives each billing cycle, up from the $100 USD that Claude Max includes. Subscriptions through Google Play are an exception on timing: the $200 USD credit comes later, by the next renewal at the latest.